Over the years, a university lab has given push access to students, visiting researchers and two contractors nobody remembers well. The lab's maintainer, Dr. Okafor, wants an AI security check on pull requests and wonders whether that long access list matters.

It does. The CI documentation of the Claude Security plugin for Claude Code says to use its GitHub Action only where everyone who can push is trusted. Text in a pull request can steer the scan, and the scan can run the pull request's code. Anyone who can push can also edit the workflow, use its model credential and pass the check.

The check therefore cannot guard against a person with push rights. Before adding the workflow, Dr. Okafor goes through the list and confirms that she trusts each person who can push. The plugin's `SECURITY.md` file covers this trust requirement.